**Two places where an issuer's `name` is recorded**

The `name` of an `auth.issuers` entry on a self-hosted Claude Managed Agents server shows up in logs and in ownership records. Each request authenticated by an OIDC token produces a log line with `auth=oidc`, that `name`, and the caller's subject as `sub=`. The server also stores the `name` as part of the creator of each resource, which is why it must not be changed after people have created resources.

```yaml
auth:
  issuers:
    - name: okta
```